The `termination-review` skill in Anthropic's employment-legal plugin treats final pay and accrued PTO (paid time off) as rules to research for each review. According to the skill, final-pay timing varies widely by state and often depends on whether the employee was terminated or resigned, so Claude researches the currently operative rule, including any waiting-time or late-pay penalties. For PTO, Claude researches whether the jurisdiction requires payout and how that requirement interacts with accrual-cap or use-it-or-lose-it policies.